**Our Claude Code plugin's eval suite has grown and `evals/` is getting messy. Can I organize cases into folders, maybe by putting related cases inside one main case?**

You can group them, but the grouping folder must not be a case itself. In `claude plugin eval` (Claude Code v2.1.269 or later), a case is a directory containing a `prompt.md`, a `case.yaml`, or both. Everything inside a case directory, such as `graders/` and fixture files, belongs to that case, so a case is the wrong parent for other cases.

Nest them under a plain directory that holds neither file:

```text
evals/
└── commit-skill/        # not a case
    ├── first-case/
    │   ├── prompt.md
    │   └── graders/
    └── second-case/
        ├── prompt.md
        └── graders/
```